**Q: Surely the Claude Agent SDK has a default cap so an agent can't loop or spend endlessly?**

It doesn't. Both limits default to no limit, so you set them yourself. `max_turns` (Python) / `maxTurns` (TypeScript) is the maximum number of turns, and `max_budget_usd` / `maxBudgetUsd` is the estimated spend at which the loop stops.

When a turn reaches either one, the SDK returns a `ResultMessage` whose subtype is `error_max_turns` or `error_max_budget_usd`. Inside your Python `query()` message loop, check it like this:

```python
if isinstance(message, ResultMessage):
    if message.subtype == "error_max_turns":
        print("Hit the turn limit")
    elif message.subtype == "error_max_budget_usd":
        print("Hit the budget limit")
```

A single-shot `query()` raises after yielding an error result, so wrap the loop in `try`/`except`.